After installing a Claude Enterprise MCP tunnel with Helm for an internal ticketing tool, a platform engineer wants the temporary credential out of his Kubernetes cluster. He assumes that removing it from the cluster also makes it stop working.

The credential is the setup token, whose holder can add or revoke a certificate authority on the tunnel. Cleaning it up takes two separate actions. The first deletes the stored Secret:

```bash
kubectl -n mcp-tunnel delete secret tunnel-setup
```

An install with another name uses that name in place of `mcp-tunnel`, and Docker Compose installs skip this command.

The second action revokes the token, which deleting the Secret doesn't do. The engineer asks an Owner to revoke it under **Setup tokens** on the tunnel's page. Until it is revoked or expires, the token still works for anyone who holds it.